Dana runs finance operations at a logistics firm, and every month she copies each Claude project's cost center and department into a spreadsheet by hand. She wants a script to read those labels for a project directly.

The Get Project Tags endpoint of the Claude Admin API does this. It retrieves the tags on one project, which are name-and-value labels, with this request:

```
GET /v1/organizations/apps/projects/{claude_project_id}/tags
```

Her script puts the project's ID in place of `{claude_project_id}` and reads the tags from the response. Dana shouldn't assume the call applies to everything in her spreadsheet, because not every project can have tags. The Admin API for project tags is also still in beta and is meant for eligible Claude Enterprise organizations.